**Inherited an agent prompt with a rule that forces periodic summaries. Dead weight on Claude Sonnet 5, or load-bearing?**

Possibly dead weight, so test the agent without it. Rules of this kind, such as "After every 3 tool calls, summarize progress," are scaffolding that forces interim status messages. Claude Sonnet 5 already gives the user regular, higher-quality updates throughout long agentic traces, meaning extended runs of tool calls and intermediate steps.

Try removing the rule, run a long task, and read what the model reports along the way. Should the updates turn out too long, too short, or focused on the wrong things for your users, describe in the prompt what they should look like and include examples.